**Time to renew the cert on our manually provisioned MCP tunnel (Helm, no programmatic access). I plan to rerun all the install-time openssl commands, CA included. OK?**

No: do not regenerate the CA. This mode has no cert-renew CronJob, so you renew by hand, but only the server certificate. From the `mcp-tunnel/` directory you kept after install, sign a fresh one with the existing CA and update the Secret:

```bash
export TUNNEL_DOMAIN=YOUR_TUNNEL_DOMAIN_HERE
openssl req -new -key data/tls.key -out /tmp/server.csr \
  -subj "/CN=${TUNNEL_DOMAIN}"
openssl x509 -req -in /tmp/server.csr \
  -CA data/ca.crt -CAkey data/ca.key -CAcreateserial \
  -out data/tls.crt -days 90 -extfile data/tls.ext

kubectl -n mcp-tunnel create secret generic mcp-tunnel-cert \
  --from-file=tls.crt=data/tls.crt --from-file=tls.key=data/tls.key \
  --dry-run=client -o yaml | kubectl apply -f -
```

The proxy hot-reloads the new certificate from the Secret mount. MCP tunnels on Claude Platform are in research preview.